Passwords that users already saved for SSH hosts in Claude Desktop on Windows aren't erased when an administrator turns saved passwords off. The app leaves them unused when connecting to a host, and its sign-in dialog no longer shows a checkbox for remembering a password. This is the behavior with `disableSshSavedPasswords` on, a setting that is placed on the device through Claude Code managed settings.